**Spend limit messages for usage credits in Claude Code**

"You've hit your individual spend limit", "org's monthly spend limit", and "team's shared budget" are Claude Code messages about usage credits. They appear when the developer's request would be billed to usage credits and those credits have reached a spend limit that the admin set. To let the developer continue, the admin opens **Organization settings > Usage** at claude.ai/admin-settings/usage and increases the limit the message names. When the message also names a plan reset time, the developer can instead wait until then.